**One conversation that launches parallel threads in Claude Code**

On Pro, Max, Ultra, Team, and Enterprise plans, a public beta lets you keep talking in a single continuing conversation while Claude opens parallel sessions on your behalf. Each of those sessions is a thread. A thread receives the shared instructions, and Claude points out the ones waiting on you. The cloud hosts them unless you ask for them to run on your own computer via Remote Control. This Claude Code feature is named projects, and you use it in the desktop app or at claude.ai/code.